**I keep several background sessions going in `claude agents` and forget to check on them. Can Claude Code ping me when one is stuck or finished?**

Yes, through a hook. Claude Code 2.1.198 (July 1, 2026) added background agent notifications in `claude agents`. Sessions that need input or that finish fire the `Notification` hook, with one of two values:

```
agent_needs_input
agent_completed
```

The first, `agent_needs_input`, corresponds to a session that is waiting on you. The second, `agent_completed`, corresponds to a session that has finished. Attach your own alert to the `Notification` hook and use these values to tell the two cases apart. You need version 2.1.198 or later, which `claude --version` will confirm.